**How do I run the Promptfoo eval for the Claude Cookbook classification guide and get scores out of it?**

Run `cd ./evaluation`, follow the setup instructions in `./evaluation/README.md`, and run the evaluation with Promptfoo, the open-source LLM evaluation toolkit. Then return to the guide's Python notebook, which loads the results with pandas and counts "PASS" entries per column:

```python
import pandas as pd

promptfoo_results = pd.read_csv("./data/results.csv")
result = (
    promptfoo_results.iloc[:, 2:].astype(str).apply(lambda x: x.str.count("PASS")).sum()
    / len(promptfoo_results)
    * 100
).sort_values(ascending=False)
```

Each value is the pass percentage for one configuration. The checked-in configuration and CSV were recorded with `claude-haiku-4-5` across five temperatures. Current models no longer accept `temperature`, so on Claude Haiku 5.5 remove those lines and compare models instead.